**Q: Meeting our platform lead tomorrow about rolling out Claude Code under Claude Enterprise. What do I bring?**

Bring two things: the list of groups that will get Claude Code, and a description of what each group's code touches. The work is split between you. As the admin, you choose which groups receive Claude Code by granting it through their roles. The platform lead usually writes Claude Code's managed settings, the boundary configuration that determines which files, commands and network destinations Claude Code can reach for each group. Claude Code needs those boundaries because it runs inside your engineering environment.